Two colleagues at a genomics core want Claude's help with quality control of single-cell RNA-seq data, but they work differently. Jonas lives in Claude Code on his workstation. Amara prefers Claude.ai. They assume they will have to hunt for two separate tools.

One skill serves both. The single-cell-rna-qc skill is distributed as a downloadable ZIP file and can be used in Claude Code as well as Claude.ai. What differs is the handling of the ZIP.

Jonas unzips it on his own computer into a new folder named single-cell-rna-qc inside `~/.claude/skills/`, then runs `/skills` in Claude Code to confirm it is listed. Amara leaves the file zipped: she opens skills in Claude, selects Add, chooses the upload option and selects the zip file. On Team and Enterprise plans, an Organization Owner can also upload the zip to the organization's skills and plugins.